**How can a shell script tell that Claude Code launched it?**

Check whether `CLAUDE_CODE_CHILD_SESSION` equals `1`. Claude Code v2.1.172 or later sets it to that value in subprocesses it spawns through the Bash, PowerShell, and Monitor tools, and also in hook commands and status line commands.

```bash
if [ "$CLAUDE_CODE_CHILD_SESSION" = "1" ]; then
  echo "started by Claude Code"
fi
```

One kind of subprocess is excluded: Claude Code does not set the variable for stdio MCP server subprocesses. If your script is an MCP server that Claude Code runs over stdio, this check won't tell you who started it.